Creating never replaces an existing document in a Claude Managed Agents (beta) memory store, the persistent storage whose text documents are called memories. A nightly job that calls `memories.create` with the same `path` each time succeeds while the path is free and fails once a memory occupies it. The job should switch to UpdateMemory, which changes a memory by its `mem_...` ID. The failed response points to the occupant in `conflicting_memory_id`; its status is `409` and its type is `memory_path_conflict_error`.